Before approving a change to her product's default model, a product analyst looks for a company that measured what happened afterward. Anthropic's case study on Runway reports two numbers for Runway Agent, which directs media models from a user's brief. In the four weeks after Runway made Claude Sonnet 5.5 the default reasoning layer, weekly Runway Agent tasks rose about 23% with the same number of people, and costs fell. The second figure covers a different window: since July, Runway raised the share of Agent video sessions that become a finished, multi-shot piece by about 20%. A finished piece means multiple shots plus voice, music or an edit. The analyst records the two results separately, since only the first is tied to the four-week period.